**Your login**, under **Package mirror**, stores your credentials when a Claude Science package mirror needs a login; each person adds their own. In the Claude desktop app, go to **Science** in the sidebar (or **Settings > Capabilities** if **Science** isn't shown), select **Add** next to **Your login**, and save your username and password or token. A file works too. Add this line to `.claude-science/conda/.netrc` in your home folder:

```
machine MIRROR_HOST login USERNAME password TOKEN
```

Create the file if needed, and make it readable only by you.